**Decision guide: DM or your own channel for Claude Tag routines**

A routine in Claude Tag is a recurring post that you describe to Claude once, such as daily meeting prep notes or a Friday recap. It can run in a direct message (DM) with Claude or in a channel. The deciding question is who needs to read the posts.

**Only you need them: use the DM.** Nobody but you can read it. Claude draws on your own calendar, email and documents there to brief you before meetings and to write up the week. It sends nothing on your behalf, and it touches your calendar only at your request.

**Someone needs the recap now and then: stay in the DM and forward it.** Claude drafts the Friday recap as a note, also called an artifact, and leaves it unsent. Whether it goes out, and who gets it, is your decision each week.

**Someone should see the posts themselves: use a channel of your own.** The same routines can run in a channel with only you and Claude in it. People you invite to that channel can then read what Claude posts.

Personal data is handled with extra steps in such a channel. To use your calendar, email or documents there, Claude first asks your permission. It then accesses them as you, and it lets you preview a post before it appears in the channel.

| Situation | Place |
|---|---|
| Prep notes for you alone | DM |
| A recap you sometimes pass along | DM, then forward the note |
| Posts that an invited colleague reads | Your own channel |